**Setup code that runs again after a restart**

After patching his host, Samuel sees his MCP server's setup routine run a second time for agents that had subscribed days earlier. The routine inserts a new row each time it runs, so he now has duplicates.

The repeat call is intended. In the non-normative SDK guidance of SEP-3415, the MCP Events extension (Final, created 2026-10-05), the SDK tracks clients that call `events/poll` in a lease table. That table is ephemeral SDK state, not protocol state, and it is never persisted. Following a restart, the next poll counts as first sight again, so the `on_subscribe` hook fires once more. This is correct, because the upstream listener has to be established again too.

For this reason server authors SHOULD write `on_subscribe` to be idempotent, meaning that running it twice has the same effect as running it once. Samuel changes his hook to check for the row first.